**Q: Sorted bars with the number printed at the end of each one: how does the knowledge-work-plugins data-visualization skill do it?**

**A:** The comparison bar chart pattern in this skill from Anthropic's Data Analyst plugin sorts the data by value for easy reading, then draws horizontal bars with `ax.barh`. For each bar it reads `bar.get_width()` and uses `ax.text` to place a label just past the bar's end, formatted as `f'{width:,.0f}'`. `PALETTE_CATEGORICAL[0]` is the first color of the skill's categorical palette, `'#4C72B0'`.

```python
df_sorted = df.sort_values('metric', ascending=True)

bars = ax.barh(df_sorted['category'], df_sorted['metric'], color=PALETTE_CATEGORICAL[0])

for bar in bars:
    width = bar.get_width()
    ax.text(width + 0.5, bar.get_y() + bar.get_height()/2,
            f'{width:,.0f}', ha='left', va='center', fontsize=10)
```